`environments.get` and `environments.processWork` divide the work routes under `/v1/environments/{environment_id}` on Claude Models on Google Cloud (Anthropic managed). The first IAM permission allows GET requests to `/work`, `/work/stats` and `/work/{work_id}`. The second allows `GET /work/poll`, `POST /work/{work_id}`, and `POST` to that work item's `/ack`, `/heartbeat` and `/stop` routes. `environments.processWork` is distinct from `environments.update`, and among the predefined roles only `roles/claude.admin` and `roles/claude.user` hold it.